**Writing workshop: improving a tool definition for the Claude API**

Take this draft description for a client tool (a tool that your own code runs) in the Claude Messages API: "Gets a stock price." It needs far more detail, because the `description` weighs more on tool performance than any other factor. Four questions drive the rewrite.

1. *What does the tool do?* It retrieves the current price for a ticker symbol and returns the latest trade price in USD.
2. *When does it apply, and when not?* It applies when the user asks for the current or most recent price of a specific stock.
3. *What does each parameter mean, and what does it affect?* The ticker must be a valid symbol for a publicly traded company on a major US exchange like NYSE or NASDAQ.
4. *Which caveats or limits matter?* It supplies nothing else about the stock or the company.

Joined into sentences, those answers form a strong description for `get_stock_price`.

The same care extends to `input_schema`, the JSON Schema object that defines a tool's parameters. In a `get_weather` tool, each property gets its own explanation:

```json
{
  "type": "object",
  "properties": {
    "location": {
      "type": "string",
      "description": "The city and state, e.g. San Francisco, CA"
    },
    "unit": {
      "type": "string",
      "enum": ["celsius", "fahrenheit"],
      "description": "The unit of temperature, either 'celsius' or 'fahrenheit'"
    }
  },
  "required": ["location"]
}
```

The `enum` narrows `unit` to two values, and `required` lists `location` alone.

For a complex tool, consider adding `input_examples` to the definition as well. It is an array of sample input objects, suited to nested objects, optional parameters or format-sensitive inputs. Every sample has to be valid against that tool's `input_schema`:

```json
{
  "input_examples": [
    { "location": "San Francisco, CA", "unit": "celsius" },
    { "location": "San Francisco, CA" }
  ]
}
```